A product manager asks why a one-line fix has taken an engineer two days. The engineer answers that the line is easy, but knowing what else depends on it is not. Igor Ostrovsky, CTO and co-founder of Augment Code, described this problem in Anthropic's case study on the company, speaking of enterprise codebases with millions of interdependent lines: “You can’t write a line of code without understanding that context.” Augment's response, in his words, was “an AI system that combines large language models with deep knowledge of an organization’s code, enabling developers to write, document, debug, and maintain software more efficiently.” Claude on Google Cloud is among the models in that system. All four activities he names draw on the same knowledge of the surrounding code.